Thrasio is one of the customers named in Anthropic's case study of Assembled, the support operations platform. According to that case study, Thrasio automated over 50% of its support tickets with Assembled Assist, the AI agent and copilot that relies on Claude. The automation led to nearly $2m in cost savings and a 50% decrease in full resolution time.